**Q: If Claude wants to run a huge shell command, will the approver on my channel lose the tail end of it?**

Not on Claude Code v2.1.211 or later. When those clients relay a permission request to a channel server, `description` and `input_preview` text arrives whole up to 3,500 code points. A longer value arrives as its start and its end around a counted `⋯ N code points elided ⋯` marker, so the end of a long command still reaches the approver. For `input_preview`, which shows the tool's arguments, the limit applies to each top-level field separately, such as a Write call's file path and content, and the JSON's structural quotes are kept.

Claude Code channels are in research preview; Team and Enterprise organizations must enable them explicitly.